Three `400` error codes of Approve Connector Request (beta, Claude Enterprise only) apply while the organization has no Connector for the listing. `connector_requires_setup` means the connector needs input at enable time that only claude.ai's settings can take, and `details.setup` says which input. `connector_previously_removed` means the organization enabled it earlier and has since removed it. `legal_attestation_required` covers any connector while the organization must accept legal terms each time it enables one. For all three, an owner can enable the connector in claude.ai, which approves the request.